**`onPress`, `onSubmit` and `onInput` in a Claude Code mod**

`onPress(e)` is the callback of a `Button` drawn by a Claude Code mod, and its `e.surface` is the app that the press came from. `onSubmit(value)` and `onInput(value)` are the callbacks of an `Input`, the text field element. Claude Code calls a control's callback when the user presses, types, or picks from a list, and the function runs in the mod's own module.

```javascript
Button({ key: 'more', label: 'Add one', onPress: (e) => { /* e.surface */ } })
Input({ key: 'new-note', label: 'Note', value: '', onSubmit: addNote })
```